# Troubleshooting: Claude Platform refuses requests for one end customer

**Symptom.** Inference requests that carry one user profile's ID are refused, while requests for your other end customers work. A user profile is the Claude Platform record that you create for each end customer.

**First check: an open enforcement action.** Anthropic can put a restriction or a ban on a profile, and while that action is open it can refuse some or all requests carrying the profile's ID. Other end customers are unaffected, which matches this symptom. Read the profile's `enforcement_status`, which is returned together with `enforcement_actions` on each profile in create, retrieve, update, and list responses. A value of `banned` means that a ban is open. A value of `restricted` means that at least one action is open and none is a ban. A value of `unrestricted` means that the profile shows no open action.

**If the status is `unrestricted`.** That value doesn't guarantee that requests go through. Anthropic can still refuse a request that carries the profile's ID for a reason that the enforcement fields don't show.

**If you run on Claude Platform on AWS.** There, `enforcement_status` and `enforcement_actions` don't always report actions, so clean-looking fields don't rule one out.

**What doesn't help.** Trying to reset the status yourself fails. Anthropic sets both enforcement fields, and a create or update request that includes either one returns a `400`. Your own field, `external_user_details.account_status`, is separate and records only your decision about the account.

**Asking Anthropic.** Include two identifiers when you ask about a refused request: the request ID of that request and the user profile's ID.